`stop_reason` takes the value `"refusal"` in a Claude Haiku 5.5 response when a safety classifier has declined the request:

```json
"stop_reason": "refusal"
```

This outcome is new compared with Claude Haiku 4.5. Server-side fallback isn't available for Claude Haiku 5.5, so the application's own client code has to check for this value and decide what happens next.